**How many tools come with PaperOffice's Claude plugin, and who does what?**

PaperOffice says the plugin gives Claude more than 300 tools, which it describes as "a complete documents operations layer." The company sums up the split of roles in its Claude marketplace listing this way: "Claude provides the intelligence. PaperOffice provides the document infrastructure behind it." By PaperOffice's account, then, the documents and the operations on them live on the PaperOffice side, and Claude is the part that takes a request and works through those tools.